Environment-specific knowledge deserves a place in CLAUDE.md so that future Claude sessions have it when they work on a project. One example is a note that `NEXT_PUBLIC_*` variables have to be set at build time rather than at runtime; another is that a Redis connection requires a `?family=0` suffix for IPv6. Entries like these are called configuration quirks in the CLAUDE.md Update Guidelines, used by the claude-md-improver skill in Anthropic's claude-plugins-official GitHub repository.